**Q: I kicked off an image with the QuickDesign CLI and left off `--wait`. So the result's gone and I have to generate it again?**

The job is still retrievable. In `@quickdesign/cli`, `quickdesign image generate --prompt … [--model] [--wait] [-o path]` starts an asynchronous job; polling with `--wait` and saving to disk with `-o` are both optional.

`image wait <requestId> [--timeout] [-o path]` resumes polling on a job started earlier and optionally downloads it. `image status <requestId>` is a one-shot check, and `image result <requestId> [-o path]` fetches a finished result. Past jobs appear under `image history [--limit]`, while `image models` lists the available image models.

To start, poll and save in one command:

```bash
quickdesign image generate \
  --prompt "studio photo of a silver bracelet on white background" \
  --model nano-banana-2 --wait -o ./bracelet.jpg
```